In a piano tutoring marketplace's prototype, the chat screen keeps one list of messages and the Claude bot keeps another, and the developer copies between them. There is also no sign of activity while a reply is pending.

Anthropic's customer support guide wires this differently in its Python Streamlit app. The `ChatBot` class, which wraps the Anthropic SDK, receives Streamlit's session state, so both sides share one history. A single method call returns each reply:

```python
chatbot = ChatBot(st.session_state)

if user_msg := st.chat_input("Type your message here..."):
    st.chat_message("user").markdown(user_msg)

    with st.chat_message("assistant"):
        with st.spinner("Eva is thinking..."):
            response_placeholder = st.empty()
            full_response = chatbot.process_user_input(user_msg)
            response_placeholder.markdown(full_response)
```

The spinner shows while `process_user_input` runs; Eva is the name of the guide's example assistant. The finished text then fills the `st.empty()` placeholder.